Before contacting Anthropic about a Claude API call that needs looking into, find the ID of that call and put it in the report. The API sends the ID in a response header named `request-id`. Python developers rarely have to parse that header themselves, because most Anthropic Python SDK methods, such as `client.messages.create()`, hand back an object with the value already stored in `_request_id`.

```python
from anthropic import Anthropic

client = Anthropic()
reply = client.messages.create(
    max_tokens=1024,
    messages=[{"role": "user", "content": "Name three rivers."}],
    model="claude-opus-5-6",
)
print("Request to report:", reply._request_id)
```

The printed ID has a form like `req_018EeWyXxfu5pfWkrYcMdjWG`.